Dana, an operations analyst on an Enterprise plan, wants Claude to drive a legacy inventory program, but the switch she needs in Claude Desktop is grayed out. That switch is **Enable computer use** in **Settings > Capabilities**, and it allows Claude to control the screen from the Code tab.

When the toggle is missing or grayed out, the first check is the plan and platform requirements. Computer use runs on macOS 14 or later and on Windows, for Pro, Max, and Ultra plans. On Team and Enterprise it is in public beta, needs Claude Desktop v18.33141.0 or later, and must be turned on by an Owner in **Organization settings > Capabilities**. After that check, Dana updates and restarts the app. She also holds a custom role on Enterprise, so she has to ask an Owner to give that role access to computer use.